**`name` identifies the member in a browser call**

In the Claude API's browser use tool (`browser_toolset_20260801`), the `name` field of a `tool_use` block holds the member tool that Claude wants to run, and `"toolset_name": "browser"` marks the block as part of the toolset. Read both fields together. The `input` object contains that member's parameters and nothing else, so it has no `action` field.

```json
{
  "type": "tool_use",
  "id": "toolu_01FkP8rTz6uYh2mNq4LsXw7v",
  "name": "key",
  "toolset_name": "browser",
  "input": { "text": "Enter" }
}
```

This block asks for the `key` member with the text `Enter`.